**Q: My connector is declared in `.mcp.json`, so the ip-legal integration check should give it a ✓, right?**

Not on that basis alone. When probing integrations, the cold-start-interview skill of the ip-legal plugin in anthropics/claude-for-legal tells Claude to report ✓ only if an MCP tool call actually succeeded. A connector that is configured but untested gets ⚪, along with a one-line how-to for confirming it. The skill forbids reporting ✓ from `.mcp.json` declarations alone and gives its reason: doing so "misleads users into thinking something is wired up when it isn't."